**An extracted entity is missing from the graph**

An entity that appeared in raw extraction can vanish silently from the finished knowledge graph. In the Claude Cookbook knowledge graph guide, this occurs when the clustering call to `claude-sonnet-5-5` omits the name from all clusters (groups of aliases under one canonical name). The remedy recommended for production is a fallback that puts any unmatched name in a cluster of its own. The underlying cause is a missing key in the Python alias map, `alias_to_canonical`, which only learns names that a returned cluster lists:

```python
for cluster in clusters:
    for alias in cluster.aliases:
        alias_to_canonical[alias] = cluster.canonical
```